An upgrader that handles only the most recent schema `Version` is not enough for a state migration in the Anthropic Terraform provider, because each earlier `Version` needs one too. The migration must also preserve what the state means: no stored value may be dropped, and none may be reinterpreted along the way. Reviewers verify both points before treating a break as non-blocking. They are conditions of "A break that comes with a state migration", one of two allowed cases in REVIEW.md of anthropics/terraform-provider-anthropic.